**Contradictory instructions about consulting the advisor**

Check the system prompt before adding any reminder to an agent built on Claude's beta advisor tool, in which an executor model consults a higher-intelligence advisor model. If it already tells the executor to hold back, with a phrase like "reserve the advisor for genuine uncertainty", a later user message urging an advisor call would contradict it. In that case the reminder, known as the mid-conversation nudge, should be left out of the agent loop altogether, because the two instructions conflict.